**Dropping earlier thinking and between-tool text**

When a model refuses midway through a Claude API stream and server-side fallback (beta) hands over to another model, some earlier content must be removed before the turn is sent back. Thinking from before the final handover goes, whether plain or redacted. So does the special block that some responses use for text between tool calls, although ordinary `text` blocks stay. The types to strip are `thinking`, `redacted_thinking` and `connector_text`, wherever they precede the last `fallback` block.